**Letting Claude through a firewall to an MCP server**

If a firewall keeps your remote Model Context Protocol (MCP) server closed to the internet, Claude can't reach it as a custom connector until the firewall admits Claude's traffic. Those connections come from Anthropic's infrastructure, so the firewall has to allow Anthropic's outbound address ranges. You find the ranges to allow on Anthropic's IP addresses page.